An example of turning a GitHub issue into a full-stack application with an autonomous agent was built for the AWS re:Invent 2025 demo. The system combines the Claude Agent SDK with AWS Bedrock AgentCore, and its code is in the repository `anthropics/riv2025-long-horizon-coding-agent-demo`. That repository has been archived and is offered as-is for reference. Anyone adapting it is advised by its README to review the IAM policies, the agent's command allowlist and the test-verification gates against their own threat model before deploying to an account with real workloads or data.